Common functionality in an MCP server belongs in reusable functions, says the Node/TypeScript guide of Anthropic's mcp-builder skill, which is only for projects already on v1 of `@modelcontextprotocol/sdk`. Its example gathers the URL `${API_BASE_URL}/${endpoint}`, a `timeout: 30000` setting, and `application/json` for both Content-Type and Accept into one axios call that hands back `response.data` and rethrows any error. The helper, taking GET, POST, PUT or DELETE and defaulting to GET, is `makeApiRequest<T>`, called like this:

```typescript
const data = await makeApiRequest<any>(
  "users/search",
  "GET",
  undefined,
  {
    q: params.query,
    limit: params.limit,
    offset: params.offset
  }
);
```